Different iOS Simulator actions in Claude Desktop add different details to Claude Code's OpenTelemetry export. Typing through a `text` call records how long the requested text was, in `sdk_host.text_length`. A gesture from `touch_path` or `touch2_path` records its number of samples in `sdk_host.point_count`. Pressing a hardware button such as `"HOME"` with a `button` call fills `sdk_host.button_name`. Starting an app with `launch` puts its bundle identifier in `sdk_host.bundle_id`, which reads `"invalid"` when the identifier doesn't pass validation. These extras, among others, attach to `claude_code.host.mobile_simulator.action` (Claude Code v2.1.213 or later).